**Which string enables file editing on a current model?**

Refactoring code, adding docstrings or writing unit tests directly in files calls for the Claude API text editor tool. The request has to state the tool's type, and one value covers Claude 4 and later models, `claude-opus-5-6` among them. In the Python SDK the entry in the `tools` list looks like this:

```python
tools=[{"type": "text_editor_20250728", "name": "str_replace_based_edit_tool"}]
```

Two different strings appear there. `str_replace_based_edit_tool` is the tool's name, the one that shows up in `tool_use` blocks, and the type for those models is `text_editor_20250728`.